**A coworker built a plugin in claude.ai and I want to suspend it temporarily. I figured I'd set it to `not_available` through the Claude Enterprise Plugins API like our company plugins. Will that work?**

It won't. Installation settings such as `not_available` control access to organization-owned plugins. For a plugin owned by a member, the Plugins API has only one way to withhold it: deletion with `DELETE /v1/organizations/plugins/{plugin_id}`. Even that is possible only when the plugin's marketplace is `manual`; a plugin in a Git-synchronized marketplace returns `400`.

Deletion is no temporary suspension. It cannot be undone, it removes every version, it withdraws the plugin's shares, and your coworker loses the plugin as well.